# Sensitivity label blocking in Claude for Excel, PowerPoint, Word, and Outlook

Sensitivity label blocking is a setting that lets an organization name the Microsoft Purview sensitivity labels that Claude's Office add-ins do not work with. The four add-ins are Claude for Excel, Claude for PowerPoint, Claude for Word, and Claude for Outlook. As long as a document or email carries one of the chosen labels, Claude does not read it, and the task pane displays a message instead.

The feature is offered on Enterprise plans. It takes effect when a member signs in to the add-in with an account in the Claude organization.

Configuration belongs to Owners and Primary Owners. They connect the organization's Microsoft Entra tenant and then pick the labels in Claude Organization settings. A single list serves the add-ins and the Microsoft 365 connector, so there is no second list to maintain.

How Claude finds a label depends on the app. In Excel, PowerPoint, and Word, it reads the label from the document on the user's device. The check covers the open document, and it also covers attached files in current Office formats and attached PDFs. If someone applies a label while the pane is open, the label takes effect once that person returns to the pane or reloads it.

Outlook uses two routes. For a received email, Claude gets the label through Microsoft Graph, while for a draft it gets the label from Outlook itself. A blocked label on either one produces "Claude is unavailable for this email". Changing a draft's label normally updates the pane immediately, and when it does not, Claude rereads the label at the user's next action in the pane.

Coverage is partial: some files and surfaces are not checked. The setting therefore should not replace the organization's own access controls.